# Code Review: Summing Claude Messages Usage API Results in Python

A teammate submitted this Python loop for a dashboard built on the Messages Usage API, the endpoint of the Claude Usage & Cost Admin API that tracks token consumption, cache efficiency and server tool usage across models, workspaces and API keys.

```python
for bucket in response["data"]:
    result = bucket["results"][0]
    created = result.get("cache_creation", 0)
    searches = result.get("web_search_requests", 0)
```

**Comment 1: every entry counts.** Each item in `data` is a bucket with a `starting_at` timestamp and a `results` list. A bucket's total is the sum over all entries in that list, so reading index 0 alone can undercount.

**Comment 2: `cache_creation` is an object.** It holds `ephemeral_1h_input_tokens` and `ephemeral_5m_input_tokens`. Add the two to get the total tokens cached for reuse.

**Comment 3: web searches are nested.** The count lives at `server_tool_use.web_search_requests`, not at the top level of a result.

**Comment 4: three key metrics are missing.** The dashboard also needs `uncached_input_tokens` for new input such as prompts and system messages, `output_tokens` for Claude's responses, and `cache_read_input_tokens` for cached tokens that were reused.

Suggested revision:

```python
for bucket in response["data"]:
    date = bucket["starting_at"][:10]
    uncached = output = created = reads = searches = 0
    for result in bucket["results"]:
        uncached += result.get("uncached_input_tokens", 0)
        output += result.get("output_tokens", 0)
        cache_creation = result.get("cache_creation", {})
        created += cache_creation.get("ephemeral_1h_input_tokens", 0)
        created += cache_creation.get("ephemeral_5m_input_tokens", 0)
        reads += result.get("cache_read_input_tokens", 0)
        server_tools = result.get("server_tool_use", {})
        searches += server_tools.get("web_search_requests", 0)
```

The `.get()` defaults let the sums continue when a field is absent from a result.